**Flag, file or default: which one wins**

Olga's shell alias launches Claude Code with one permission mode, while her settings file names another. She isn't sure which decides what Claude can do without asking.

For a new terminal session, Claude Code takes the permission mode from the first of these that applies:

1. The `--permission-mode` flag, or `--dangerously-skip-permissions`
2. `permissions.defaultMode` in a settings file
3. The built-in default

Suppose her `~/.claude/settings.json` contains this:

```json
{
  "permissions": {
    "defaultMode": "plan"
  }
}
```

Running `claude --permission-mode default` starts in Manual mode, since the flag comes first. Running plain `claude` starts in plan mode. With neither flag nor setting, the built-in default applies. Conversations that the VS Code extension starts follow the extension's own list instead of this one.